A data engineer asked for automation advice on her pipeline repository and received only a couple of ideas under each heading. She is mostly interested in one area and wants more choices to compare there.

That short list is how the Claude Code Setup plugin normally answers. After analyzing a codebase, it surfaces the top 1-2 highest-value recommendations per category, the categories being MCP servers, skills, hooks, subagents and slash commands. A longer list comes from asking about a specific type. If she types "what MCP servers should I use?", Claude Code Setup gives an expanded list of 3-5 options for that type. She can therefore use a general prompt for an overview of all five categories and a specific prompt for the one that she cares about.